Someone who wants to change how often the policy-monitor sweep runs, where matter workspaces are or what the intake path is in Anthropic's claude-for-legal privacy plugin will find all three in one place: the Workflow section of the privacy-legal practice profile. The status of document storage, the privacy tool and Slack, plus their fallbacks, is recorded in a different section, which the profile calls Integrations. The `/privacy-legal:customize` skill is the way to edit either one.